A sales coordinator at a furniture wholesaler spends much of her week in Webex calls with store buyers. She already uses Claude for her writing, and she wonders whether there is a ready-made way to bring her meetings into it as well.

The Claude marketplace lists a plugin called Webex Meetings. Its listing describes it as "AI-powered workflows for Webex meetings," which matches her need, since her calls all take place on Webex.

To get it, she opens the listing at claude.com/marketplace/plugins/webex-meetings and selects "Add to Claude," a link that opens in a new tab. The same page shows the plugin's eight tools, among them `webex-list-meetings` and `webex-create-meeting`, so she can check what Webex Meetings covers before she adds it to Claude.